**Zoom Meeting SDK for Windows v6.7.2: required method counts**

Zoom Meeting SDK for Windows v6.7.2 requires 6 auth methods plus 9 meeting methods to be implemented, according to the zoom-meeting-sdk-windows skill in the partner-built Zoom plugin. The skill warns that different versions have different requirements, so these counts apply to v6.7.2. For another version it suggests verifying the required methods with this command:

```bash
grep "= 0" SDK/x64/h/*.h
```